Claude Enterprise's customer-managed encryption key (CMEK) feature takes a single key, such as one from AWS KMS, and applies it to the whole organization. You can add only one, and the addition can't be undone: the key can't be removed from the organization or replaced afterward. Adding it also turns off or changes some features for every user. To try CMEK first, use a separate organization.